To save money, a home-renovation estimator starts each job on Claude Fable 5.2 and routes follow-up questions to a different Claude model, forwarding the full history. The developer assumes the second model sees the first model's reasoning, because every request succeeds.

Success proves nothing here. That reasoning travels in thinking blocks, and at the November 9, 2026 launch no other model read the thinking blocks of Claude Fable 5.2 or Claude Mythos 5.2. The API dropped those blocks when a conversation switched models, and it raised no error. This was one of four changes from Claude Fable 5.1 that could break code. The estimator's follow-up model therefore works without that reasoning. If a later answer depends on it, the developer can keep that part of the job on Claude Fable 5.2.